**The `/context` command in Claude Code**

`/context` reports how a Claude Code session's context window is actually being used at the moment you run it:

```
/context
```

The output is a live breakdown organized by category, accompanied by optimization suggestions. It also names the CLAUDE.md files and auto memory files that loaded. You can run it at any point, and its numbers come from your own session, unlike example token counts, which vary with CLAUDE.md size, MCP servers and file lengths.